Sometimes two latency techniques for a long Claude API conversation cannot run together, and the choice has to come from measurement. This can happen when a workload relies on context editing or compaction and also wants a message thread, which lets follow-up calls send only new messages. Where the thread rules out the needed technique, time each option as a competing alternative. Replacing the excluded technique with something else changes the model's input, which calls for a fresh recall check on the eval.